**Q: My understanding is that thesis-tracker cares about evidence against my position just as much as evidence for it. Do I have that right?**

You do. One of the notes in the thesis-tracker skill, in Anthropic's anthropics/financial-services repository, says to "Track disconfirming evidence as rigorously as confirming evidence". Disconfirming evidence is information that counts against the investment thesis.

A companion note holds that a thesis should be falsifiable, meaning that some outcome could show it to be wrong. In the skill's words, "if nothing could disprove it, it's not a thesis". The workflow reflects both ideas: a new thesis lists 3-5 key risks that would invalidate it, and each update log entry records whether a development strengthens, weakens or neutralizes a specific supporting pillar.